**The `batch-response` Bundle**

`batch-response` is the Bundle a FHIR server returns for a batch, and it can arrive with HTTP 200 OK overall even though its entries have mixed results. The example in the `fhir-developer` skill of Anthropic's Claude for Healthcare plugin has three entries, with statuses 200 OK, 404 Not Found and 201 Created. The failed one reports its error as an OperationOutcome under `response.outcome`, with severity `error` and code `not-found`.

```json
{
  "response": {
    "status": "404 Not Found",
    "outcome": {
      "resourceType": "OperationOutcome",
      "issue": [{"severity": "error", "code": "not-found"}]
    }
  }
}
```